**Questions and answers: connector addresses and metadata for MCP App embedded sites**

An embedded site is a website that an MCP App, served by a remote MCP server, loads in an `<iframe>` inside its view in Claude. Claude must allow the site's origin, which the server declares in `frameDomains`.

**I added my connector by URL. Does that make it a custom connector?**
Not always. For embedded sites, adding by URL is one condition, and the other is that the address matches no listing in the Connectors Directory. A connector with a listing is a directory connector, and Claude applies different rules to it.

**Can I append `?v=2` to my listed connector's URL to test a new build?**
No. The query string plays no part when Claude compares an address with the listings, so the connector still matches. Give the new build an address of its own.

**I added my test connector many months ago, and Claude doesn't ask me to allow origins. What should I try?**
A connector of that age may not count as custom. Remove it from Claude and add it again. Embedded sites for custom connectors are also limited to some organizations and conversations, so the request may still not appear.

**I set `domain` and `permissions` on the `resources/list` entry and `csp` on the content item. Why does only `csp` apply?**
When the content item that `resources/read` returns has `_meta.ui`, Claude ignores the `_meta.ui` of the `resources/list` entry. Move all three fields, `csp`, `domain`, and `permissions`, into `_meta.ui` on the content item.